# Writing workshop: the error message that a Skill's validator prints

Today's text is a single line of output from a validation script in an Agent Skill, a package of instructions and scripts that Claude runs in a code execution environment. The reader of that line is Claude, which has to fix whatever went wrong.

## Where the line appears

The Skill updates 50 PDF form fields from a spreadsheet. Its workflow is analyze → create plan file → validate plan → execute → verify. The plan file, `changes.json`, is validated before any change is applied to the PDF. The utility script that applies values is documented in the Skill like this:

````markdown
**fill_form.py**: Apply field values to PDF

```bash
python scripts/fill_form.py input.pdf fields.json output.pdf
```
````

## Draft one

```text
Validation failed
```

This draft reports a failure without locating it. Unvalidated, a 50-field update can go wrong in four ways: Claude might reference non-existent fields, create conflicting values, miss required fields, or apply updates incorrectly. The message gives no hint about which problem occurred or which field is involved.

## Draft two

```text
Field 'signature_date' not found. Available fields: customer_name, order_total, signature_date_signed
```

Validation scripts should be verbose and specific, and this version meets that standard. It names the offending field, states what is wrong with it, and lists the fields that do exist. The list includes `signature_date_signed`, which gives Claude the information to correct `changes.json`.

## Exercise

Write messages of equal precision for two other cases: a required field that the plan omits, and two planned values that conflict.